**`Esc` in sampling and form dialogs (MCP Inspector TUI)**

`Esc` does not immediately dismiss a sampling dialog or a form elicitation dialog in the MCP Inspector TUI, the Inspector's terminal interface. It opens a one-line prompt instead, and the next key decides the outcome:

- `r` rejects a sampling request (`sampling/createMessage`).
- `d` declines an elicitation.
- `c` cancels an elicitation.
- Any other key goes back to the form, with everything you typed still in place.